`connect()` in mcp-server-fhir (anthropics/healthcare), when called with no arguments, reads `FHIR_BASE_URL` and `FHIR_CLIENT_ID` from the environment and runs a SMART standalone login with PKCE (Proof Key for Code Exchange). On a desktop it opens the browser and listens on `localhost:53682/53683`. In a headless or VM environment, set with `FHIR_AUTH_MODE=manual`, it returns the sign-in URL instead, and the user finishes by passing the pasted callback URL to:

```
connect_complete({callback_url})
```